A data scientist at a protein engineering group wants to know whether any of the computed sequence numbers actually predicts which designs will express or stay soluble in the lab.

The binder-gauntlet back-tests, in Anthropic's anthropics/life-sciences repository, did not test that. They did not calibrate any descriptor, such as GRAVY (mean hydropathy) or net charge, against measured expression or solubility, and their ranges describe only 24 public reference proteins, none of them assayed for the back-tests.

The back-tests page does point to a route. Public datasets of laboratory-tested de novo designs exist, and Proteinbase is one of them. A customer with the right to use such a dataset could compute the calibration, after first checking the dataset's terms for the intended use. None of that data is reproduced in the back-tests, so the data scientist would need to obtain a dataset and run the comparison herself.